Four stages stand between an idea for a VillageSQL (MySQL) extension and its delivery, according to the Claude marketplace listing for VillageSQL Skills: feasibility analysis, incremental implementation with parallel code review, a CTO quality audit and live user acceptance testing. Distinct phases of this process, guarded by strict quality gates, belong to five specialized personas named Product Strategist, Architect, Team Lead, CTO and End-User. The skill whose workflow is organized this way is `vsql-extension-builder`.